# Before and After: Rohlik Group's Operations with Duvo's Agents

Rohlik Group is a customer of Duvo, a startup that builds AI agents on Claude. Anthropic's case study calls Rohlik Europe's leading online grocer, with more than €1.5 billion in revenue and thousands of commodity-linked SKUs (stock-keeping units) across five markets. All figures below come from that case study.

| Workflow | Before | With Duvo |
|---|---|---|
| Commodity price tracking | Quarterly at best, often not at all | Continuous monitoring |
| Product availability (supply chain planning) | 78% | 93% in two weeks |
| Inbound delivery confirmations | 52% | 90%, covering every supplier daily |

Other workflows are reported as changes, without a starting value. Promotional setup dropped 65-70%, and the chasing involved in supplier onboarding fell 50-70%. Annual supplier negotiations became one month shorter, with approximately 80% of the process automated, starting at preparation, continuing through contract generation, and ending with write-back to the ERP (enterprise resource planning system).

The price-tracking change carried a savings figure. Duvo monitors prices, builds negotiation cases, and initiates supplier outreach, and in the first week this work across 120+ SKUs and 15+ suppliers yielded €1.45M in annualized savings.

Duvo's own engineering also has a before and after. Ondrej Romancov, Head of Product Engineering, said critical context used to disappear between agent handovers before the company adopted the Claude Agent SDK, a collection of tools for building agents on top of Claude Code. "Now we run one capable agent per job with access to all the tools it needs," he said. "Context stays intact across the entire operation."